**Matching the JWT `iss` claim**

The `iss` claim of a JWT and the URL recorded for its identity provider have to be identical; the Claude API requires an exact match. This rule concerns federation issuers, the external OIDC identity providers that an organization registers and trusts for the RFC 7523 jwt-bearer grant. The recorded URL is held in the `issuer_url` field of the `FederationIssuer` object.